**Precision, recall and specificity for Claude app evals**

Precision, recall and specificity are the confusion-matrix metrics to use when an eval set for a Claude-powered app contains both positive cases (the condition is present) and negative cases (it is absent). Precision is the share of the app's positive calls that were correct. Recall is the share of true positives that the app found. Specificity is the share of true negatives that it correctly left alone. On such a mixed set, accuracy should not be the only figure reported.